Caution comes first, a reasonable-care standard follows, and mainstream adoption arrives last: the legal profession went through that sequence with email and with cloud storage. Anthropic thinks the same progression is the probable course for Claude and similar generative AI tools in legal practice. As a sign of it, Anthropic points to ABA Formal Op. 512 (2024) and later state and local bar opinions, which apply existing duties without banning use. The forecast is Anthropic's view, not legal advice.